**Q: I've been shipping software for years and I'm wary of tools that impose a process on me. What thinking is behind Anthropic's Feature Development Plugin?**

The plugin's stated philosophy is that building features requires more than just writing code. Its README, in the `claude-plugins-official` repository, names four practices:

- Understand the codebase before making changes.
- Ask questions to clarify ambiguous requirements.
- Design thoughtfully before implementing.
- Review for quality after building.

The Feature Development Plugin embeds these four practices in a structured workflow that runs automatically when you use the `/feature-dev` command. Exploration, questions and design come before implementation, and the quality review follows it.